**I'm new to making videos with QuickDesign. When would I actually want to run the Topaz upscaler?**

The QuickDesign skill names three situations for `topaz-video-upscale`, its Topaz model for raising video resolution. The first is when your final video, with all its segments joined, is too low-resolution for the place it will be delivered; the skill's example is a 1080p reel going to a platform that prefers 4K masters. The second is when your source footage is older or lower in resolution and you want to clean it up before publishing. The third is when frames heavy with text or detail need extra crispness. The skill also cautions that fine product detail such as label text can soften in a Topaz upscale.